**Decision guide: is Claude for Word right for this document?**

Claude for Word is a Microsoft Word add-in for Pro, Max, Team, and Enterprise plans. Answer these questions in order before you start.

**Can your Word run it?** Use Word on the web, Microsoft 365 Word on Windows at Version 2205 or later, or Word on Mac at version 16.61 or later with macOS 13.3 or later. Older builds will not run the add-in, and neither will Word on iPad, Word on Android, or Word 2016 and 2019 with a perpetual or volume license.

**Is the file a `.docx`?** If it is a legacy `.doc`, save it as `.docx` before using Claude.

**Do you trust where it came from?** Only trusted documents should be used. A downloaded template, an emailed file, or a counterparty's draft may contain prompt injection: hidden instructions placed in text, comments, tracked changes, headers, or footers that steer the add-in toward extracting data, modifying records, or destructive actions.

**Are you comfortable with what Claude will read?** It reads the open document's text, comments, tracked changes, footnotes, tables, and bookmarks, and no other document. Highly sensitive or regulated data falls under your organization's data handling policies, and documents with highly sensitive or privileged data are not recommended without proper controls.

**What happens to the result?** Final client deliverables and counterparty sends need human review. Litigation filings and audit-critical documents need verification. If the task is really a legal or financial judgment call, Claude for Word is not recommended as a replacement for that judgment.